Web search in the Claude API can be reached by two routes. In one, code execution makes the call, and the code filters results before they enter the context window (dynamic filtering). In the other, Claude calls the tool directly and nothing is filtered. Starting with `web_search_20260209`, the first route is the default, expressed as `["code_execution_20260120"]`; the second is expressed as `["direct"]`. Either value belongs in the tool's `allowed_callers` field.

```json
{
  "type": "web_search_20260318",
  "name": "web_search",
  "allowed_callers": ["direct"]
}
```

This entry takes the unfiltered route.